A startup founder has just watched a working demo: a visitor started a shared browsing session on the site, and a support teammate joined it. She asks her developer what comes after the basics.

The Zoom plugin's get-started guide for the Zoom Cobrowse SDK, in Anthropic's knowledge-work-plugins repository, lists three next steps once basic integration is done:

- Configure privacy masking, linked at `features.md#masking`.
- Set up annotations, linked at `features.md#annotations`.
- Implement Bring Your Own PIN, linked at `features.md#byop`.

These follow the guide's four basic steps, which are getting SDK credentials, setting up a token server, integrating the customer SDK and setting up the agent view. The get-started guide only names the three items, so her developer should follow those links into `features.md`.